**We maintain the Claude Code copy that our launcher runs on SSH hosts. When a Claude Desktop on 3P update rolls out, which do we update first, and how do I know the target version?**

Update the launcher's copy first, before the devices update. Every Claude Desktop update can raise the Claude Code version it passes to the corporate launcher, and Claude Desktop accepts only that version or, in some setups, a limited range of patch releases around it.

To find the number, open the Claude Desktop release notes. Each release lists a `Bundled Claude Code version`. Don't use a pre-release build or a release that needs a newer Claude Desktop, since Claude Desktop accepts neither.